A tech lead has seen a line-counting tool print a schedule and a dollar amount for his order-management code, and he wonders whether those numbers will end up in the modernization brief. In Single-system mode of `modernize-assess`, from the code-modernization plugin for Claude Code, they do not. The first step, Inventory, runs two `scc` commands, the second of which lists the most complex files:

```
scc legacy/$system
scc --by-file -s complexity legacy/$system | head -25
```

Here `$system` is the name of the system being assessed. Claude is told to use scc's COCOMO figure only as a relative scale index and to ignore the "Estimated Schedule Effort" and dollar lines. According to the command, those lines project a human-team timeline and budget, which are invalid for agentic modernization.